No investment, trading, lending, underwriting, compliance, supervisory or customer-related decision may rest solely on an output of Anthropic's advisor plugin, and independent review is required. The outputs are AI-generated and may be erroneous, inaccurate, incomplete or outdated, or may leave things out. They do not count as professional advice, a recommendation, a suitability or fiduciary determination, a credit or underwriting decision, or an offer or solicitation. Anthropic gives these warnings in the disclosure for Claude for Financial Advisors.